**Running Chromium or rootless podman inside Claude Code's Linux sandbox**

Chromium and rootless podman create user namespaces. For sandboxed commands on Linux that need this ability, Claude Code 2.1.305 (October 20, 2026) introduced an option to permit it. The cost is weaker isolation, because permitting it gives those commands a way past the file protections of the sandbox. The setting that grants the permission is `sandbox.allowNestedUserNamespaces`.